**Q: If I lower effort on my Claude API requests, will the tokens stream out faster?**

Not noticeably. Effort is the setting that controls how many tokens a Claude model spends on thinking, text and tool calls, and lowering it leaves output speed, the rate at which tokens are written, about where it was. Each call gets shorter because there are fewer tokens to wait for.

The price is some capability, so check answer quality on your eval before shipping the lower level. If faster output from the same model is what you want, that is a separate feature: fast mode, set through the `speed` field on a request, which buys speed with dollars instead of capability.